**Measuring how often Claude reasoned during an agent run**

To count which steps of a Claude API tool loop involved reasoning, the request settings aren't enough. A model such as `claude-sonnet-5-6` reassesses on every request whether thinking is needed, so one step may reason before calling a tool while the step that reads the result does not, or the reverse. The response content gives the answer for each request: reasoning is confirmed by finding a block of type `thinking`.